A product manager at a media startup is deciding whether a first AI feature must be a full agent, and she asks how an established video company began. Descript did not start with agents. It first integrated Claude in mid-2024 for structured AI workflows, features such as "Edit for clarity" and "Create clips." These ran through predetermined orchestration steps and used a large language model (LLM) as an API call within a fixed pipeline. According to the Descript case study on claude.com, Claude excelled in those workflows at understanding the flow of content and at creating compelling clips from longer videos. Underlord, Descript's AI agent, came after these workflows.